**Scripting a bulk move from `coordinator` to `multiagent_20261001` in Claude Managed Agents. What must the script carry over for each agent so nothing gets lost?**

Two things: the list of subagents and the advisor, the model that the agent consults for guidance. The migration update replaces the entire `multiagent` block, and whatever it omits takes its default. Without `advisor`, the advisor is disabled. Without `subagents.predefined_agents`, the list is empty and the agent loses its listed subagents.

```json
{
  "multiagent": {
    "type": "multiagent_20261001",
    "subagents": {
      "type": "enabled",
      "predefined_agents": [
        { "type": "agent", "id": "agent_01HqR2k7vXbZ9mNpL3wYcT" }
      ]
    },
    "advisor": { "type": "enabled", "model": "claude-opus-5-6" }
  }
}
```

Fill in each agent's own subagent entries and advisor model. Omitted settings keep their stored values only in later updates, after the agent has the new type. The feature is in beta, and Amazon Bedrock supports neither this type nor advisor models.